**Worked example: moving a team from solo delegation to shared delegation**

*Situation.* Priya leads a small operations team. She uses Claude Cowork for her own tasks: she writes Claude a brief, steps away to attend to other things, and returns to the results, steering the work from wherever she happens to be. She now wants her colleagues to delegate to Claude too, and she wants everyone to know what has been handed off.

*Step 1: separate personal work from team work.* Tasks that Priya simply wants to hand off and collect later still fit Claude Cowork. Tasks that belong to the whole team call for a product built around shared work.

*Step 2: pick the product for team work.* Claude Tag is meant for work that belongs to a team. Her colleagues tag Claude in Slack, so delegation happens in the open and everyone stays in the loop.

*Step 3: prepare the people.* Priya looks for training at Claude Academy (academy.claude.com), where Anthropic's education team offers free courses, tutorials, and use cases for learning to use AI safely, effectively, and with intention. The course that matches her situation is "Building effective human-agent teams". It explores the benefits of going from single-player AI to multiplayer AI, and it teaches how to get a team ready for that shift. She notes for her colleagues that this course is in beta.

*Result.* Priya keeps Claude Cowork for her own handoffs, introduces Claude Tag in Slack for shared work, and asks the team to take the beta course before the change.